**Q: I've heard that grading the finished product tells you nothing about whether a student can collaborate with AI. Should I drop product-focused tasks?**

You don't need to. Claude Academy's Teaching AI Fluency course includes outcome-based assignments among its assignment types, and the lesson "Designing assignments for AI Fluency" says that although they focus on products, they reveal collaboration skills. The lesson gives two examples: having students improve AI outputs, and having them compare different AI systems. If you want more direct evidence of a student's decisions, the same lesson lets you combine an outcome focus with process-based work, such as annotated chat logs, or with reflection-based work, such as learning journals.